**What happens to traffic above committed capacity?**

It is still served, but on standard terms for both service and price. An organization that exceeds its commitment during a busy week should read its Claude cost data with that in mind: the zero token cost seen for covered requests doesn't extend to the excess. This is how the beta Usage and Cost Analytics API reflects requests beyond committed Priority Tier capacity.